**Q: My understanding is that privacy was why Wedia went with Anthropic over another model vendor. Have I got that right?**

A: Yes, that is the reason Wedia CTO Olivier Grenet gave in Anthropic's case study. "We partnered with Anthropic because privacy is paramount to us and our clients," he said. Wedia, a digital asset management provider, had been told by another LLM provider that images would remain private. Grenet said that provider's communication was vague, so Wedia couldn't assure its customers that their data was secure. He contrasted this with the setup Wedia chose: "With Anthropic and Amazon Bedrock's privacy-centric architecture and transparent approach, we trust there are no data leaks, and can communicate that trust to our clients."